Before a reviewer relies on the figures in a household's portfolio drift analysis, three kinds of concern are brought to their attention: valuation, timing and reconciliation. If none turned up, the words "none identified" appear instead. In Claude for Financial Advisors, this disclosure is the "Open data-quality items" flag, defined in the `drift-analysis.md` template of the portfolio-rebalance-review skill.